**What is `execution_identity` for, and can I skip it if I plan to name a role on each session anyway? Claude Managed Agents, Amazon Bedrock.**

You can't skip it. Amazon Bedrock requires `execution_identity` when you create an agent in Claude Managed Agents (beta on Bedrock). The field is `executionIdentity` in Java and PHP, and `ExecutionIdentity` in C# and Go.

It names the IAM role that the agent's sessions run as. A session that names another role runs as that role instead, so your per-session plan works, and the agent's role applies to any session that names none. For the field's format and sample requests, see AWS's [Run your first agent on Amazon Bedrock AgentCore Runtime](https://docs.aws.amazon.com/bedrock/latest/userguide/claude-managed-agents-bedrock-first-agent.html).